**Q: I'd love to show a "you might ask next…" hint in my chat UI. Can the TypeScript Agent SDK predict that, and will I get one after every reply?**

It can, though not on every turn. Set `promptSuggestions: true`, since the default is `false`. After a turn, Claude Code then emits a `prompt_suggestion` message that carries a predicted next user prompt.

```typescript
import { query } from "@anthropic-ai/claude-agent-sdk";

for await (const message of query({
  prompt: "Analyze this code",
  options: { promptSuggestions: true },
})) {
  console.log(message);
}
```

Some turns produce no suggestion at all, for example while your account is close to or at its usage limit. Build the interface so that it works when the hint is missing.